Step 4, "Format as DOCX," is where the S&P Global tear-sheet skill (partner-built plugin in Anthropic's anthropics/financial-services repository) produces its Word document. Claude reads `/mnt/skills/public/docx/SKILL.md` for docx creation mechanics, which use docx-js via Node. The output filename follows this pattern:

```
[CompanyName]_TearSheet_[Audience]_[YYYYMMDD].docx
```

Claude saves the finished file to `/mnt/user-data/outputs/` and presents it to the user. The skill's Style Configuration and the audience reference file's formatting are applied in this step too.